Scrolling through a long gradebook in Claude, a teacher loses track of which column is which, and scores appear as raw decimals like 0.87.

Claude Sheets, the spreadsheet built into Claude and in beta on Pro, Max, Ultra, Team, and Enterprise plans, has manual layout controls for this. Right-clicking a row number or column letter lets him freeze, group, move, or resize it, so he can freeze the column of student names. "Number format" in the toolbar shows numbers as currency, percentages, dates, and more. For a title that spans several columns, he selects the cells, right-clicks, and selects "Merge cells."

The header may take care of itself. When Claude Sheets recognizes a block of cells with a header row as a table, it gives the block a table look and keeps the header in view while he scrolls.